**Sample inputs for testing a prompt**

A prompt template for Claude needs inputs to fill it before it can be tested. Suppose the template takes one input, a question from the user. The developer then collects several different questions to merge into it, such as "How far away is the Moon?", "What's 2+2?" and "How do I make oatmeal?". This collection of sample inputs is called the evaluation dataset, and assembling it is the second step in a prompt evaluation workflow, right after drafting the prompt.